Saving `reference_id` next to each verdict is one of the design choices for a production Inference hooks server. That server is the AI security service Anthropic calls on behalf of a Claude Enterprise organization, and `reference_id` is a value it sends back with a verdict. When the verdict is a deny, the same value shows up on the denial's entry in the Activity Feed. A server that stored it at decision time can later look up its own record for any denial listed there.